**Q: I went looking for the artifact settings for our company's Claude account and I can't change anything. Who is actually allowed to?**

On Claude Team and Enterprise plans, changing organization settings, including the ones for artifacts, is limited to people with the Owner or Primary Owner role. Enterprise plans add one more route: a person in a custom role that has been given the appropriate admin permissions can change them as well. Custom roles for this purpose are an Enterprise option, so on a Team plan you need an Owner or the Primary Owner. If you are a regular member, ask one of those people to make the change in Organization settings > Artifacts.